**I'm writing handlers for Zoom meetings starting, ending and people joining. Where in the webhook body does the Zoom plugin's example find the details?**

All three handlers in the Zoom plugin's webhook server example (Anthropic's knowledge-work-plugins repository) read from `payload.object`. For `meeting.started` the handler takes `id`, `uuid`, `topic` and `start_time`. For `meeting.ended` it takes `id`, `uuid`, `topic` and `duration`, which it logs in minutes. For `meeting.participant_joined` it takes `participant` and logs that participant's `user_name`. Two of the handlers:

```javascript
function handleMeetingEnded(payload) {
  const { id, uuid, topic, duration } = payload.object;
  console.log(`Meeting ended: ${topic} (Duration: ${duration}min)`);
}

function handleParticipantJoined(payload) {
  const { participant } = payload.object;
  console.log(`Participant joined: ${participant.user_name}`);
}
```